**Old assumption, new behavior: four Claude Platform changes to re-check**

Each entry pairs an assumption that code or an operator might hold with what a December 2026 release reported.

**Assumption:** A Claude Managed Agents cloud sandbox can call the Claude API with whatever credential it holds.
**Reported December 15, 2026:** The Claude API started rejecting more calls from cloud sandboxes whose network access was `limited`. Calls made with another organization's API key or token were one example. Because the errors reached sandboxes in stages, a call that still succeeded in one sandbox could already be rejected in another.

**Assumption:** The `anthropic.compaction` span holds the model and token usage of a compaction.
**Reported December 16, 2026:** API tracing, which exports OpenTelemetry spans, covered compactions in Managed Agents sessions and placed those values on the spans for the compaction's model requests. Queries aimed at the compaction span needed an update.

**Assumption:** The Plugins API always spells `content_scan.reason`, a field of a plugin's content scan, with hyphens.
**Reported December 14, 2026:** The spelling followed the `ce-plugins-2026-09-01` beta header. A request without the header got `credential_exposure`, while SDK and `ant` CLI releases that sent it got `credential-exposure`. This test matches only when the header is sent:

```python
if reason == "credential-exposure":
    flag_plugin()
```

Review such comparisons before upgrading.

**Assumption:** Removing a project leaves the work running in it untouched.
**Reported December 11, 2026:** The Compliance API gained the ability to delete projects in the new projects experience, and their files. Deleting such a project deleted its remote sessions as well, which could affect chats that continued in them. Export anything you must keep before sending the delete.